"Conversation not found. The requested conversation either doesn't exist or you don't have permission to access it." Members of a Claude Team or Enterprise organization see this message on a shared chat URL after the person who created the chat has been removed from the organization. Removal ends the remaining members' access to that person's chats, and chat snapshots shared with the organization are no exception.